A second layer of protection against `sub` parsing edge cases is possible in a GitHub Actions federation rule for Claude API Workload Identity Federation. The owner's name already appears inside the token's `sub` claim, but the rule can also check the owner on its own as defense in depth. That explicit check is written as `"repository_owner": "your-org"` under `claims` in the rule's `match` block.